**Getting extensions into the signed certificate on an older OpenSSL**

A VM with OpenSSL 1.1.1 can still sign the server certificate for a manually installed Claude Platform MCP tunnel (research preview). The extensions, including the wildcard Subject Alternative Name, have to reach `openssl x509 -req` by a route that release supports, which rules out the 3.0+ option `-copy_extensions`. Write them to `data/tls.ext` and end the signing command with the flag that loads that file:

```bash
-extfile data/tls.ext
```